# Legacy seat models on Claude Enterprise

New Claude Enterprise plans use one seat type, the Enterprise seat, with usage-based billing. Two older seat models still exist for organizations that were set up earlier, and the seat names in **Organization settings > Members** reveal which one applies.

## Standard and Premium seats

An organization that sees **Standard** and **Premium** seats on that page is on an older seat-based Enterprise plan. These are legacy seat types. They can't be bought under a new Enterprise contract, and they exist only for organizations provisioned with them before the transition to usage-based billing.

| Seat type | What it includes |
| --- | --- |
| Standard | Core Enterprise features and usage limits |
| Premium | Everything in Standard, plus higher usage limits |

Billing on a seat-based plan is a flat monthly fee per seat, and that fee includes the seat's usage limits. Specific prices come from the organization's Anthropic Contact or from Anthropic's Sales team.

At the next contract renewal, a seat-based plan becomes a usage-based plan with the single Enterprise seat. An organization that wants to migrate earlier asks its Anthropic Contact or the Sales team.

## Chat and Chat + Claude Code seats

The second legacy model has **Chat** seats and **Chat + Claude Code** seats. Organizations on it switch to the single Enterprise seat at their next renewal, when they sign a new contract. That seat includes Claude Code, Cowork, Chat and more.

HIPAA-ready Enterprise organizations are the exception. They are provisioned with separate Chat and Chat + Claude Code seat types and are not eligible for the unified seat.